**Pushwoosh ManyMoney Tools Compared by Verb**

The tools listed for Pushwoosh ManyMoney, a Claude marketplace plugin for working with a Pushwoosh project, are named with a verb followed by an object. Sorting them by that first word separates four families.

*Clone tools.* Six listed names begin with `clone_`: `clone_email_template`, `clone_filter`, `clone_journeys`, `clone_line_preset`, `clone_push_preset` and `clone_rich_media`. Their objects are templates, filters, journeys, presets and rich media.

*Create tools.* The creation family is the largest of the four shown here. It includes `create_account_group`, `create_account_invite`, `create_api_token`, `create_application`, `create_application_group`, `create_campaign`, `create_cloud_page`, `create_dashboard` and `create_dashboard_widget`. Where the clone names refer mostly to messaging content, several of the create names refer to accounts, tokens, applications and dashboards.

*Connect tools.* Four names start with `connect_`: `connect_legacy_email_template`, `connect_meta_ad_accounts`, `connect_meta_integration` and `connect_stripe_integration`. Meta appears in two of them and Stripe in one, while the remaining tool names a legacy email template rather than an outside company.

*Archive, cancel, check and compile tools.* The last group uses different verbs. Archiving has two entries, `archive_journey` and `archive_journey_v2`. Alongside them are `cancel_message` and `check_device`, and the plugin also offers `compile_filter`.

Some objects cross families. Journeys appear under both archive and clone, filters appear under both clone and compile, and email templates appear under both clone (`clone_email_template`) and connect (`connect_legacy_email_template`).